**Reading what an agent passed to Write**

The text an agent sends to the Write tool, and its target path, can be read from the streamed message as `block.input["content"]` and `block.input["file_path"]`. Such a block sits in `msg.content`, has type `"tool_use"` and is named `"Write"`. Checking each attribute with `hasattr` and confirming that `block.input` is a dict lets other blocks be skipped safely. The Claude Cookbook's September 2025 chief of staff notebook applies this pattern with the Python Claude Agent SDK, to catch plan-mode plans, in `capture_message_content`.

```python
if hasattr(block, "input") and isinstance(block.input, dict):
    if "file_path" in block.input:
        write_tool_paths.append(block.input["file_path"])
```